Every night, a warehouse operations team runs a Claude API agent that reconciles shipments through a long chain of tool calls. Nobody opens the logs, yet the agent is free to write plans and notes between steps, and the team lead wants the job to finish sooner.

A system prompt instruction telling the agent to write no text outside its tool calls is worth testing here. A model writes output tokens one at a time, so each token it skips shortens the time to last token, which is how long the entire response takes. The condition for trying it is met, since nobody reads the text.

There is a risk on long-horizon tasks like this one: commentary can help keep the model on track. The team should therefore measure accuracy as well as latency, and repeat that check on each model that they would run the agent with.